The Claude Console form for submitting plugins to Anthropic's directory is no longer supported. A submission made through it can be moved to the developer portal. Open **Plugin submissions** in the Claude Console, and if the submission has a **Withdraw** button, select **Withdraw**. Then submit the plugin again at claude.ai/directory/manage from a claude.ai account. A submission without that button follows a different route, by email to `directory@anthropic.com`.